**Q: Why does the privacy-legal plugin interview me at all? Couldn't it ship with a standard privacy playbook?**

The cold-start interview in Anthropic's privacy-legal plugin (repository anthropics/claude-for-legal) exists to learn how your particular privacy team works. It aims to find out which regulations actually apply to you, what you will and won't agree to in a data processing agreement (DPA), and what a good privacy impact assessment (PIA) looks like at your company. The skill's stated reasoning is that privacy practices vary widely between companies: "A B2B SaaS processor has almost nothing in common with a consumer app controller." For that reason, the interview determines which kind of company it is dealing with before anything else.